On-demand compaction on the Claude API (beta `compact-2026-09-04`) leaves timing to the application. A request that asks Claude to summarize the conversation may follow any completed turn. A typical trigger compares the estimated size of the next request with a limit you choose below the model's context window. The estimate comes either from the `usage` of the last response or from sending the same messages to the token counting endpoint.